Anthropic's internal Sales plugin for Claude Cowork, built by Jared Sires, can be installed by a new hire on day one. It supplies 20-plus skills already wired into the tools the sales team uses: Salesforce, Intercom, Gong, Google Calendar, Gmail, Google Drive and BigQuery. Before the plugin existed, every new hire spent weeks figuring out their own workflow, according to Anthropic's article of June 5, 2026.